A `Workspace` object is what the Claude API's Get Workspace endpoint (`GET /v1/organizations/workspaces/{workspace_id}`) returns when the call succeeds with status 200. Anthropic's example response shows eleven top-level fields: `id`, `archived_at`, `compartment_id`, `created_at`, `data_residency`, `display_color`, `external_key_id`, `name`, `tags`, `type` and `user_profile_id`. Two of them, `data_residency` and `tags`, hold nested objects in that example, while the others hold strings.